**Total beginner here, never written a line of code. If I tried Lovable, what would I have to do myself and what would it take care of?**

Your part is to describe what you want to build, in plain language. According to Lovable's listing in the Claude Marketplace, Lovable then handles three things for you: the setup, the architecture and the code. The listing files this capability under the heading "Start creating instantly" and says the purpose is to let you focus on your vision. The starting input is therefore an ordinary description of your app or website, and the technical work of setting it up, structuring it and coding it falls to Lovable.